**Q: Our DLP tool pulls Claude project documents from the compliance API. Downloading every one just to spot duplicates is slow. Any way around it?**

Ask for the metadata first. In the Claude API, `GET /v1/compliance/apps/projects/documents/{document_id}/metadata` returns `md5` and `size_bytes` for a project document without sending the text itself. Both values are computed over the UTF-8 encoding of the document text, which lets a DLP (data loss prevention) consumer dedupe documents or match them against known hashes with no need to download each one. When you hash text on your side for comparison, encode it as UTF-8 so the results line up. Fetch the full text from `GET /v1/compliance/apps/projects/documents/{document_id}` only for the documents that your hash check singles out.